A charge of $0.125 USD is what the second attempt costs in Anthropic's illustration of refusals and fallback on Claude Platform. Most of it, $0.10, pays for reading 20,000 input tokens at $5 per million; the remaining $0.025 pays for a 1,000-token answer at $25 per million. The figure rests on an assumption that both models count the input equally. This amount is the retry on Claude Opus 4.8, after Claude Opus 5.5 declined the request.